**My understanding is that a good AI coding agent should slot into our current Git, test and deploy setup, and we shouldn't have to rework our process around it. Is that a fair expectation?**

Yes, and Anthropic's Code Modernization Playbook sets the same bar. It says agentic coding solutions must integrate with the development workflows and toolchains a team already has. The playbook names four kinds of tooling specifically: version control systems, testing frameworks, build tools and deployment pipelines. Each should work naturally with AI assistance, and the playbook adds that this should require no changes to established processes. Working with all of your tools is one of the capabilities it tells organizations to assess when choosing a solution for modernizing legacy code.